Less delegation than you planned for can simply be a model default. If an agent running on Claude Opus 4.8 seldom hands work to subagents (helper agents that take on pieces of a task), it is showing the model's tendency to spawn fewer of them. Prompting steers this. For coding, spell out that fanning out across items or reading multiple files calls for several subagents in the same turn. Also mark the opposite case: work it can complete directly in one response, like refactoring a function already in view, needs no subagent.